`copyFullResponse` is a Boolean global config key in Claude Code that changes how the `/copy` command behaves. Its default is `false`, in which case `/copy` shows a picker when the response contains code blocks or blockquotes, and you choose one block or the full response. With `true`, `/copy` copies the full response every time and skips the picker. Save it in `~/.claude.json`, because Claude Code ignores it in `settings.json`.

```json
{
  "copyFullResponse": true
}
```